A shell script that calls the Claude API's `/v1/messages` endpoint over plain HTTP can borrow the credential from an `ant` CLI login. It needs a bearer token, the version header `anthropic-version: 2026-10-21` and a JSON content type.

```sh
curl https://api.anthropic.com/v1/messages \
  -H "Authorization: Bearer $(ant auth print-credentials --access-token)" \
  -H "anthropic-version: 2026-10-21" \
  -H "content-type: application/json" \
  -d '{"model": "claude-opus-5-6", "max_tokens": 1024, "messages": [{"role": "user", "content": "Hello"}]}'
```

The bearer value comes from the `--access-token` flag of `ant auth print-credentials`.